A gym-chain app serves three kinds of Claude requests: workout plans, class blurbs and a weekly report that deserves extra retry attempts. Its developer plans a factory class that builds a differently configured client for each.

Anthropic advises against more than one Anthropic Java SDK client per application. Every client carries a connection pool and thread pools, and these are more efficient when requests share them. Three clients would mean three sets of pools.

The app should build one client at startup and pass it to each feature. For the report's temporary difference, `withOptions()` gives a modified configuration on top of the same connection and thread pools:

```java
AnthropicClient client = AnthropicOkHttpClient.fromEnv();

AnthropicClient reportClient = client.withOptions(optionsBuilder -> {
    optionsBuilder.maxRetries(5);
});
```

Workout plans and blurbs keep using `client`, which this call leaves as it was.